`$searchDocuments->run($block->input)` executes a tool directly from application code, which is the required step when a PHP program wants extra fields on a result under the Claude SDK's beta tool runner. That runner has no callback for mutating the `tool_result` block it generates. The code instead visits each tool call in the message and assembles the result itself.

```php
foreach ($message->content as $block) {
    if ($block instanceof \Anthropic\Beta\Messages\BetaToolUseBlock) {
        $toolResults[] = [
            'type' => 'tool_result',
            'tool_use_id' => $block->id,
            'content' => $searchDocuments->run($block->input),
            'cache_control' => ['type' => 'ephemeral'],
        ];
    }
}
```

The finished array goes to the runner through `pushMessages()`.